**A successful response is not the signal to start**

Your attach script finishes without an error, and production requests are queued for the workspace. Under Enterprise Frontier Safeguards (EFS, beta on Claude Platform), it is too early to release them if they must be stored in your Google Cloud Storage bucket, since an Admin API attach isn't effective immediately. The thing to check is the bucket itself: make sure that objects land in it first. Meanwhile the bucket's record in the API, its External Storage, already shows the status `active`.